Which tool is failing or slow in a Claude Managed Agents session? Call counts, failures and median duration for each configured tool, with a jump to any individual call, are on the **Tools** tab of the Console session viewer's Inspector panel. Per-thread status, context size and cost, a context-size chart for the current thread, and thread switching are on its **Threads** tab. Both require being a Developer or Admin.